The owner of a small tenant-letter drafting service asks her contractor a blunt question: what will it cost just to find out whether the cheaper Claude API setup works?

Validation is real API spend, and it can be estimated up front. A minimal eval costs inputs × configs × baseline cost per task. With 25 frozen requests, 4 configurations and a baseline of $0.08 per task, one pass is $8. An effort sweep, which compares effort settings, means several configurations at several trials each, so repeats add to that. Using a model as judge adds spend of its own.

The contractor presents total expected runs and cost once and gets it approved as a budget; individual runs inside it need no fresh approval. A shadow-run on live traffic is separate. It roughly doubles production spend for as long as it runs, so it gets its own approval.